**NextAuth.js v4: where does the ES256 setting live?**

*First time wiring a custom provider. My JavaScript app uses NextAuth.js v4 with Sign in with Claude, and I was told the tokens are ES256. Which property do I touch?*

Put `id_token_signed_response_alg` inside the provider's `client` option and give it the value `ES256`:

```js
client: {
  id_token_signed_response_alg: "ES256",
},
```

With that in the provider definition, NextAuth.js v4 accepts the ES256-signed ID tokens that Anthropic issues by default for Sign in with Claude, which is in beta. The property controls only what NextAuth.js accepts. How Anthropic signs the tokens is decided by your app's **ID token signing algorithm** setting in the Claude Console.